**Q: What's the difference between `BatchCreateRequest` and `BatchCreateRequestParams` in Anthropic's Rust SDK? The names look nearly identical.**

One wraps the other. `BatchCreateRequestParams` describes what you ask Claude: the model, the messages and `max_tokens`. `BatchCreateRequest` is a single entry of a Message Batch, and it pairs those parameters with a `custom_id`, an identifier that you choose yourself.

```rust
let params = BatchCreateRequestParams::builder()
    .model("claude-opus-5-6")
    .messages([MessageParam::user("Summarize Hamlet")])
    .max_tokens(16000)
    .build();

let entry = BatchCreateRequest::builder()
    .custom_id("request-1")
    .params(params)
    .build();
```

The `custom_id`, "request-1" in this example, comes back on the matching result line. The Message Batches API returns results in any order, so that ID is how you tell which answer belongs to which request. The wrapped `BatchCreateRequest` values are what you pass to `create`.